When an organization is limited to reading through the Claude Tag API (beta, Claude Enterprise only), its attempts to make a change are refused with status `403`. The limit applies to the organization itself, and the Anthropic account team can say what that organization may change. The error code marking this read-only condition is `claude_tag_writes_not_enabled`, found in `error.details.error_code`.